Rosa, office manager at a small veterinary practice, set Claude up in Slack months ago. Every so often Claude messages her with ideas for more channels it could join. She has already placed it everywhere she wants, so she marks each message read and moves on. None of her colleagues get them.

These messages come from Claude Tag, Claude's Slack integration. About once a week, Claude sends the person who connected the workspace a direct message suggesting public channels to add it to. Rosa receives them because she connected the workspace.

To end them, she opens any one of the suggestion messages and selects **Stop these suggestions**. If she wants Claude in another existing channel later, she can invite it there in Slack as usual.